New hires at a drone-survey software firm take a short quiz on how Anthropic gets into a customer's Amazon S3 bucket. The author is stuck on the answer key for the two roles that handle conversation records and review files.

The Enterprise Frontier Safeguards (EFS) Terraform setup file on Claude Platform gives the transcripts and review roles a trust policy with three statements:

1. `AnthropicRolesAssumeWithExternalIdAndPurpose` allows `sts:AssumeRole`.
2. `AnthropicRolesNameTheirPurpose` allows `sts:SetSourceIdentity`.
3. `OnlyNamedRolesMayRemove` denies `sts:AssumeRole`.

Both Allow statements check `aws:PrincipalOrgID`, the role's `sts:SourceIdentity` values, the role's caller ARN pattern (`ArnLike`) and that the caller is not a role under a path (`ArnNotLike`). The trick question concerns `sts:ExternalId`, which only the first statement checks. Staff can study the review-only copy, but a customer runs only the file from the **Connect storage** dialog box.